The cursor in a Claude Tag API list response, `next_page` in the JSON, is present as long as more pages remain. Send it back unchanged as `page` (`Page` in C# and Go), and never parse, modify or build one. Paging is finished only when the JSON shows `"next_page": null`. A page of channels may contain fewer channels than the limit, or none at all, and still include a cursor. The API is in beta for Claude Enterprise organizations only.